For Claude Models on Google Cloud (Anthropic managed), the usage endpoint is the one part of the legacy Usage and Cost API that is available. A developer calls it through the organization-level base URL and authenticates with Google Cloud credentials rather than an Admin API key. Among predefined IAM roles, `roles/claude.admin` is the only one that allows the call.